# Decision guide: must an update to a Claude Tag credential include the secret?

A Claude Tag Bundle credential is a secret held by a Bundle and added to the requests a session sends to an outside service. The Claude API's beta Update Bundle Credential endpoint asks for that secret again only in certain cases.

Start from the credential's current scope, which the endpoint's response shows as two arrays beside the `auth` object. This excerpt is for a bearer credential:

```json
{
  "allowed_hosts": ["api.example.com"],
  "auth": {"headers": [{"name": "Authorization"}], "type": "bearer"},
  "path_prefixes": ["/api/v1/"]
}
```

`allowed_hosts` names the hosts that receive the credential, and `path_prefixes` names the starts of the paths.

**You only want a new name.** Send `{"display_name": "Internal billing API"}` and nothing more. No secret is needed, and the omitted `allowed_hosts`, `auth` and `path_prefixes` are left as they were.

**The credential will match requests it did not match before.** Include the secret. Adding a second host to the credential above is one such case. Setting its `path_prefixes` to null or an empty list is another, because that allows every path. Each array is sent as the whole list.

**A setting in `auth` changes.** Include the secret. The `type` you send must match the credential's, and for `bearer` and `basic` the object you send replaces the whole `auth` object.

When the secret is required, it has to come from your own records. The bearer response above gives each header's `name`, here `Authorization`, and leaves out its value.